Something in Lena's modified workflow step is failing, and the output she sees is too thin to explain it. She is a backend developer contributing in her spare time and wants to know where to look.

Claude Code Base Action's contributing guide suggests three debugging approaches. During development she can use `console.log`. For runtime issues she checks the GitHub Actions logs. For local runs she can use `act`, the tool from `nektos/act` that the project uses to run GitHub Actions locally, with the `-v` flag for verbose output:

```bash
act push -v --secret ANTHROPIC_API_KEY="$ANTHROPIC_API_KEY"
```

This command passes her `ANTHROPIC_API_KEY` environment variable to the run as a secret of the same name. Since Lena's complaint is a lack of detail on her own machine, the verbose `act` run fits her case.